**A region message blocks the speed boost on Agent Platform**

Priyanka builds booking software for dental clinics and uses Claude Code with Fable 5.2 on Google Cloud's Agent Platform. When she tries to speed up replies, she gets a complaint about her region. Her scripted runs show no gain either.

She is trying to use fast mode, the configuration that makes supported models up to 2.5x faster at a higher per-token cost. On Agent Platform, it works only when Opus 5.6 or Fable 5.2 runs in the global region, the US multi-region or the EU multi-region.

In any other region, `/fast` shows a message containing `Fast mode needs Vertex region`, and non-interactive sessions run at standard speed. Priyanka fixes both symptoms by setting a supported region before she starts Claude Code:

```bash
export VERTEX_REGION_CLAUDE_FABLE_5_2=global
```

Fable 5.2 needs Claude Code v2.1.322 or later here, and Opus 5.6 needs v2.1.354 or later.